A recipe site's editing assistant has a custom find-and-replace tool, and the developer pulls its arguments out with a regular expression. After a move from Claude Opus 4.1 to Claude Opus 5.6, edits involving "crème brûlée" or "1/2 cup" sometimes fail, and so do some exact matches.

Two tool input changes are relevant. Compared with Claude Opus 4.5 and 4.1, Claude Opus 5.6 might escape Unicode characters or forward slashes differently. A tool call's `input` (`Input` in the C# and Go SDKs) should therefore be read with a standard JSON parser, which replaces the regular expression.

The second change applies only when coming from Claude Opus 4.1: string parameters keep their leading and trailing newlines on Claude Opus 5.6. Any tool that matches strings exactly needs a check, and the find-and-replace tool is one of those.